**Hi! I pasted `https://editor.example.com/app/` straight from my browser into `frameDomains` for my MCP App. Is that fine, and would one bad line break the rest?**

That entry won't work. `frameDomains`, the list of origins that an MCP App view in Claude embeds in an `<iframe>`, takes origins only, so remove both the path and the trailing slash and write `https://editor.example.com`. If your host name is internationalized, write its `xn--` form.

A malformed entry doesn't take the others down with it. Claude handles any entry in an unaccepted form as if you had never declared it, and the remaining entries still apply.

A refused origin is different for a custom connector (one added by URL): if Claude's own check refuses a single origin, the whole view doesn't open.